**What the Anthropic SDK's OpenTelemetry support records**

The Anthropic SDK's OpenTelemetry support, a stable feature, can turn two kinds of SDK activity into spans, the OpenTelemetry records of individual operations. One kind is a request: the SDK can emit a span for every request it sends. The other is a tool use: every tool use executed by the SDK's tool runner can get a span as well. In an observability platform, both kinds can be viewed nested within the traces that the application itself produces.